**SEP-1036 and token passthrough**

SEP-1036, the Model Context Protocol (MCP) proposal for URL mode elicitation (created 2025-07-22, status Final), rejected token passthrough as a way to give MCP servers access to third-party services. Two variants were turned down: passing the MCP client's token along to external services, and having the MCP client obtain additional tokens and hand them to the MCP server. Both were refused because of the security concerns documented in MCP's Security Best Practices. The proposal instead sends the user to a URL in the browser, outside the client. It is a historical record, and the current MCP specification is authoritative.